**Q: On a revoked connector share, I've been reporting `actor` as the person whose connector it was. A teammate says that's wrong. Who's right?**

Your teammate is. In the Compliance API feed (`GET /v1/compliance/activities`), `claude_artifact_connector_share_revoked` records that a member's share of a connector (MCP server) on an artifact was revoked, so the artifact stops running that connector's calls with the member's access.

The `actor` is whoever revoked the share. It is the system when the sharing member was found to have view access only. The member whose share it was appears in `shared_by_user_id`, as a tagged ID. The same record names the artifact in `claude_artifact_id` and the connector in `mcp_server_id`. Report `shared_by_user_id` as the sharer and `actor` as the revoker.